**Who runs the app and who provides the models**

Two parties share the work in this setup. The organization handles installation and operation on machines under its own control, while Anthropic supplies the Claude models that answer the application's calls. That split is what it means for the Claude Science desktop app to be client-side software. The standalone app has since closed, and Claude Science has become part of Claude.